# Gambit Robotics in Stages: From Founding to Long-Term Vision

These stages come from Anthropic's case study of Gambit Robotics, which builds a Claude-powered kitchen device. Only the founding carries a calendar date.

**Founding, January 2025.** The co-founders selected the kitchen as their domain. Because it spans demographics, cultures and income levels, they judged it both a problem worth solving for nearly everyone and a good setting for training models.

**Model selection.** Several AI models were evaluated before Gambit chose Claude for its core product, with reasoning, context and tone deciding the matter. The requirement was a model that could keep an entire cooking session in memory and handle occlusions, partial camera views, heat changes and mid-action talk without over-correcting or hallucinating.

**Ongoing development.** Much of the engineering is complex, stateful logic. The team works on different tickets in parallel Claude Code context windows, reviews the output with custom checks and tooling, and uses plan mode to regain context on returning to a task, which reduced ramp-up time and eased shipping features and fixing bugs.

**After six months of testing.** Across multiple prototypes, the most consistent user feedback was that real-time, recipe-specific guidance sets Gambit apart. The system adapts whether people cook faster, slower or out of order.

**Near term and long term.** The co-founders see a massive near-term opportunity in augmentation and assistance; Nicole Maffeo said people primarily want cooking made easier and quicker with better results, not end-to-end automation. Their long-term belief is that homes will have specialized, distributed robotics, including robotic arms capable of end-to-end cooking.